**Stopping prompts and definitions from choosing teammate models**

Normally a spawn prompt or a subagent definition can give a teammate in an experimental Claude Code agent team its own model. To override both, so that all teammates use the value of `CLAUDE_CODE_SUBAGENT_MODEL`, or the lead session's current model when that variable is unset or equals `inherit`, turn on the force option. On Claude Code v2.1.257 or later, that means setting `CLAUDE_CODE_SUBAGENT_MODEL_FORCE=1`.